**Q: I've used web fetch in the Messages API, where I had to declare it explicitly. Do I need a separate opt-in for Managed Agents, and where do my domain restrictions go?**

No separate opt-in is needed. In Managed Agents on Claude Platform, web fetch (the tool that retrieves full webpage and PDF content) belongs to the agent toolset. As soon as you add that toolset, web fetch is on by default. This differs from the Messages API, where you add a `web_fetch` tool to each request's `tools`.

Configuration lives on the toolset's `web_fetch` entry. Domain lists go there, and in Managed Agents they take no paths. The `max_content_tokens` limit, which guards against large content consuming excessive tokens, goes on the same entry.